Exactly one delta, already holding the finished summary, arrives when the Claude Messages API condenses a conversation during a streamed request. No fragments of the summary come earlier, which sets it apart from how text blocks stream. A start event (`content_block_start`) precedes it and a stop event (`content_block_stop`) follows it. This is the pattern of the `compaction` block produced by threshold compaction, in beta under `compact-2026-01-12`, and its single `content_block_delta` is typed `compaction_delta`.